**Q: I want people auto-admitted from the waiting room in our Zoom Meeting SDK app. I suspect tweaking the SDK's UI won't be enough. Am I reading that right?**

You likely are. For goals such as "auto-admit" or "control admission", the Zoom plugin's Meeting SDK forum-questions reference (Anthropic's knowledge-work-plugins repository) says you likely need the host controls, and sometimes the REST API, rather than just SDK UI changes. Its general pattern for waiting room questions is to distinguish meeting settings, which belong to the host or account, from SDK client behavior. The same distinction applies to the other common waiting room questions it lists: enabling or disabling the waiting room, and notifications and UI behavior.